**How long until the app looks for a portal change?**

About 10 minutes is the usual gap between checks when an administrator changes a setting in the Claude for Government portal and waits for a running app to look for it. That interval belongs to the periodic re-check in Claude Desktop, which also asks Claude for Government for changes every time it is launched. If the device runs a release older than 1.46388.1, expect a gap of about 30 minutes between periodic checks instead.